**One command at the end of a shift**

Kofi is on call for an e-commerce support tool. A test conversation with the team's agent on Amazon Bedrock has served its purpose, and he wants to put it away from his shell without writing a program or working out a JSON payload.

The beta Archive Session endpoint for Managed Agents on Amazon Bedrock can be called with a single curl command, and that command sends no request body:

```bash
curl https://bedrock.$AWS_REGION.amazonaws.com/anthropic/v1/sessions/$SESSION_ID/archive \
    -X POST \
    -H 'anthropic-version: 2026-10-21' \
    -H 'anthropic-beta: managed-agents-2026-04-01' \
    --aws-sigv4 "aws:amz:$AWS_REGION:bedrock" \
    --user "$AWS_ACCESS_KEY_ID:$AWS_SECRET_ACCESS_KEY" \
    -H "x-amz-security-token: $AWS_SESSION_TOKEN"
```

Kofi exports `AWS_REGION`, `SESSION_ID` and his three AWS credential variables first. The session is identified in the URL, `-X POST` sets the method, and the last three lines supply AWS Signature Version 4 authentication.